`dart-migrate-to-checks-package` is a skill in the Dart and Flutter plugin for Claude, the official Claude plugin for Dart and Flutter. It replaces uses of `expect` and similar functions from `package:matcher` with their equivalents from `package:checks`. The migration runs in that direction: `package:matcher` is the starting point and `package:checks` is the destination.